**Running Claude on a GitHub event with no @claude mention**

Some workflows need Claude to act without anyone tagging it in a comment. Adding a `prompt` input to the step achieves this: whichever GitHub event fires the workflow, execution proceeds directly and no @claude mention is required. There is no separate switch to set, because the presence of `prompt` is the condition. Claude Code Action names this behavior agent mode, or Automation Mode, and covers it in its Experimental Features documentation.